**The error keeps naming a new block**

You delete one rejected thinking block, resend to the Claude API, and get the same 400 pointing further down. This repeats because more invalid blocks follow the one you removed. To finish in one pass, strip the reported block together with all later blocks of type `thinking` or `redacted_thinking`. Histories with a `role: "system"` message, or with the same role twice in a row, need all such blocks stripped. Everything else stays, and what you removed must not go back in. That clears the "bound to a different conversation" error on models like `claude-sonnet-5-6`.